To track spending per team, a grocery-delivery company routes Claude API traffic through an in-house gateway named in `ANTHROPIC_BASE_URL`. An operations engineer needs organization-administration rights in the `ant` CLI and doesn't want that powerful token passing through the gateway.

Three measures keep a token with the privileged `org:admin` scope away from it:

```sh
ant auth login --profile admin --admin --base-url https://api.anthropic.com
ant profile set base_url https://api.anthropic.com --profile admin
env -u ANTHROPIC_BASE_URL ant --profile admin models list
```

The `--base-url` flag keeps the login itself off the gateway (`--admin` needs `ant` 1.39.0 or later). The second command matters because an existing profile, meaning a saved login, keeps the base URL of its first login. The `env -u ANTHROPIC_BASE_URL` prefix goes in front of every command run on that profile.

Since the login makes `admin` the active profile, he should activate another one afterwards.